A developer building a travel-planning agent wants Claude to pace itself over a long itinerary search. She has been estimating its allowance from the size of the JSON her server uploads, and the numbers look alarmingly large.

She is measuring the wrong thing. On the Claude API, a task budget tells Claude how many tokens it has for a full agentic loop. The budget counts what Claude sees: thinking, tool calls, tool results and text. Request payload size is not the measure, so she should size the budget against those four kinds of content.

The feature is in beta, needs the `task-budgets-2026-03-13` beta header, and supports models including `claude-opus-5-6`. The setting goes in `output_config`, shown here in Python:

```python
output_config = {
    "effort": "high",
    "task_budget": {"type": "tokens", "total": 64000},
}
```